Common-law jurisdictions serving over two billion people are where one nonprofit leader thought a partnership with Anthropic could grow. His view depended on a condition: a Claude-powered WhatsApp chatbot for court case information would first have to prove itself in India, and if it did, he considered the model replicable across the Global South. The claim came from Utkarsh Saxena, CEO and co-founder of the legal-tech nonprofit Adalat AI.